Not every request in a Claude API Message Batch produces a reply. A request can fail, be canceled or expire, and Ruby code has to find out which case it has before reading a message. The Ruby SDK reports the case as a Symbol (`:succeeded`, `:errored`, `:canceled` or `:expired`) in `type` on `entry.result`, so branch with `case` on that field.

```ruby
client.messages.batches.results_streaming(batch.id).each do |entry|
  case entry.result.type
  when :succeeded then puts "#{entry.custom_id} has a message"
  when :errored then puts "#{entry.custom_id} failed"
  when :canceled, :expired then puts "#{entry.custom_id}: #{entry.result.type}"
  end
end
```